A caution shown on a saved skill in Claude Desktop v20.3155.1 could mean that the skill held an Office file, a program, or an archive other than .zip and had passed the scan. The 2026-12-24 release allowed people in third-party (3P) deployments to save such skills, covering most kinds of programs and most non-.zip archives. The feature that changed was skill scanning, governed by `skillScanningEnabled`.